**Q: Am I right that claude-code-security-review looks for hardcoded secrets and weak crypto as well as SQL injection?**

You are. The GitHub Action's README lists hardcoded secrets under data exposure, together with sensitive data logging, information disclosure and PII handling violations. Its cryptographic issues are weak algorithms, improper key management and insecure random number generation.

SQL injection is one of several injection attacks the README names; the others are command, LDAP, XPath and NoSQL injection, and XXE. Under authentication and authorization, it lists broken authentication, privilege escalation, insecure direct object references, bypass logic and session flaws. Input validation problems cover missing validation, improper sanitization and buffer overflows.